**Q: After registering an issuer for Anthropic workload identity federation, is the `jwks` part of the response just a type label?**

It holds more than that. In the example response of the Claude API's beta Create Federation Issuer endpoint (`POST /v1/organizations/federation_issuers`), the `jwks` object describes how the issuer's signing keys are obtained. With `type` set to `discovery`, it also carries `ca_cert_pem` and `discovery_base`, shown here with placeholder values:

```json
"jwks": {
  "type": "discovery",
  "ca_cert_pem": "ca_cert_pem",
  "discovery_base": "discovery_base"
}
```

The `discovery` type resolves keys through OIDC discovery and is the default. When no `discovery_base` is set, the issuer URL must be publicly reachable over HTTPS. The other two shapes of `jwks` are `explicit_url` and `inline`.